**Choosing a monitoring tool for the new unified Claude experience**

On Enterprise plans, the new unified Claude experience (Chat and Cowork unified in admin settings) combines chat with cloud sessions that run in an Anthropic-managed sandbox. Several tools that an organization may already use apply to it, each with a different reach.

**To cover the conversations themselves, use the Compliance API.** It covers conversations in the unified experience, and the access keys you already hold work with it.

**For analytics, use the Analytics API.** It covers analytics for the unified experience, again with your existing access keys.

**For administration, keep using the Admin API.** Your current access keys continue to work there as well.

**If you already export OpenTelemetry (OTEL) data, expect the familiar events.** Once OpenTelemetry export is set up in Organization settings, a conversation's cloud session emits the same events as other cloud sessions. By default those events carry metadata only. Anthropic recommends using the Compliance API, so an admin deciding between the two should start there.

**To watch the VM on a user's computer, consider an EDR sensor.** Endpoint detection and response (EDR) support is in beta and is set up through your device management (MDM) tool, which runs your sensor inside the virtual machine on the user's computer. Don't choose it for visibility into the cloud sandbox: Anthropic manages that virtual machine, and the sensor doesn't cover it.

| Need | Tool | Configured in |
|---|---|---|
| Conversations | Compliance API | Organization settings |
| Analytics | Analytics API | Organization settings |
| Cloud session events | OpenTelemetry export | Organization settings |
| VM on a user's computer | EDR sensor (beta) | MDM tool |